**Memory paths that differ only in capitalization**

*Suppose my agent's memory store holds both `Notes.md` and `notes.md`. Is that a problem when the self-hosted Claude Managed Agents worker runs on my Mac?*

On a default macOS volume, yes. macOS volumes ignore case unless set up otherwise, so two memory paths that differ only in upper and lower case collide once the worker writes the store to disk. For this reason Anthropic recommends a case-sensitive filesystem for self-hosted workers that mount memory stores in the Managed Agents beta. On such a filesystem, `Notes.md` and `notes.md` stay distinct. Case sensitivity is a recommendation, whereas a POSIX filesystem is a requirement.